`"error"`, as a value of `prefix_mismatch_behavior` in the Claude API, fails any request whose replayed thinking blocks don't match the conversation that produced them. It applies to preserved-thinking models such as Claude Fable 5.2. The value must not run in production while a measured-but-unfixed cause of prefix mismatches remains, meaning a history edit that the team has found and quantified but not removed. The alternative for that period is `"drop_block"`, a stopgap that loses the affected reasoning and keeps serving.